To find out whether your installed verifier can handle the entries in your Access Transparency log (beta), compare its release with the leaf versions in play. Entries under `0x01` work with any release, and those under `0x02` require `v0.2.0` or later, because support covers only versions defined at release time. Assume the log may switch whenever a supporting release is out, and upgrade promptly on publication. The command that reports the release in use is `axt-verify version`.